An application cannot assume that a tool run by Anthropic has always finished when a Claude API response comes back. Completion is the common case for server tools like `code_execution`, but there are two main exceptions. In one, the same turn also calls a client tool, which the application must run itself. In the other, the server-side loop has paused, and the response signals this with the stop reason `pause_turn`.